**Beginner here. I save resumption tokens in my database and load them later, and now I see `resumption_token_invalid`. What did I break?**

That code has two possible causes: the token is malformed, or Anthropic didn't issue it. It arrives in `error.details.error_code` on a 400 `invalid_request_error` from the Claude API when you use the Resumable Messages beta (header `resumption-2026-10-08`).

The fix is to send the token unchanged. Compare the value you loaded with the value the API returned at the end of the response, and make sure your save and load steps leave it exactly as it was. The API doesn't start the turn over when it returns this error. An expired token produces a different code, `resumption_token_unusable`.